Mateo runs an MCP server that publishes live match scores. Nobody calls a tool to change the feed, because the server updates it on its own. He wants to know whether some listeners hear about a goal much later than others.

The MCP Inspector's passive fan-out run suits this case. Give `--load-subscribe` a resource URI and name no tool: the Inspector calls nothing and listens for the length of `--load-duration`.

```bash
mcp-inspector --cli https://example.com/mcp --method tools/call --load \
  --load-subscribe feed://live --load-subscribers 50 --load-duration 30
```

Fifty sessions listen to `feed://live` for 30 seconds, which requires an HTTP or SSE server. Read the result with one caveat. With no triggering call to start the clock, delivery latency runs from the moment the first subscriber receives each update. The figure therefore shows the spread among subscribers, not the absolute cost of the fan-out.